**I capped web fetch content at 100,000 tokens. Is that an exact ceiling, and does a longer page fail?**

It's approximate, and a longer text page gets cut short. The `max_content_tokens` parameter on Claude's web fetch tool sets how much fetched content enters the context. When a page runs past that amount, the tool truncates it, which keeps token usage under control on large documents.

```json
{
  "type": "web_fetch_20250910",
  "name": "web_fetch",
  "max_content_tokens": 100000
}
```

Expect the real input token count to differ from your number by a small amount. Also note what the cap covers: it works on text content only. Binary content, PDFs for example, is not limited by this parameter.